**Q: Where are the QuickBooks and Gmail specifics in the Small Business plugin?**

The file `small-business/shared/absent-is-not-zero.md`, in Anthropic's knowledge-work-plugins repository, sets out the general rule that skills must not read missing data as a real figure. It keeps the detail with the connector it belongs to and points to two files. `quickbooks-report-traps.md` covers summary objects that contradict their own rows, meaning a payload's summary disagrees with the line items it was computed from. `gmail-inbox-traps.md` covers label queries, machine noise and credentials.